`tools` is an optional parameter of the Model Context Protocol (MCP) `sampling/createMessage` request, which a server sends to have the client sample an LLM. It is an array of `Tool` objects that the model may use during generation. The field depends on a client capability: if `tools` is provided but `ClientCapabilities.sampling.tools` is not declared, the client MUST return an error. Sampling is deprecated as of protocol version 2026-07-28 (SEP-2577).

```ts
tools?: Tool[];
```